**Handover memo: where our two MCP tunnel hosts get their values**

To the incoming operator: we run MCP tunnels on Claude Platform (research preview) with Docker Compose in two places. The cloud VM uses programmatic access, and the test laptop uses the manual install. Both need a tunnel domain and a tunnel token, obtained in different ways.

**Cloud VM.** The setup component authenticates through Workload Identity Federation (WIF), using an OIDC token from the VM's identity provider. After `docker compose run --rm setup`, both values sit in files:

```bash
export TUNNEL_DOMAIN=$(sudo cat data/tunnel-domain)   # before writing the proxy config
export TUNNEL_TOKEN=$(sudo cat data/tunnel-token)     # before starting the stack
docker compose up -d
```

No WIF cleanup follows. Those tokens last 1 hour by default and lapse without any action, which leaves nothing to revoke once setup is done.

**Laptop.** Its compose file has no `setup` service. The manual flow serves local development and testing, or any tunnel where **Set up programmatic access** stayed off. The tunnel detail page in the Claude Console lists the **Domain** (pattern `abcd1234.tunnel.anthropic.com`); the **Token** is fetched with the eye icon beside it. Export them as `TUNNEL_DOMAIN` and `TUNNEL_TOKEN`. The remaining work is also by hand: generate the certificate authority and server certificate, register the authority in the Console, write the proxy config and `docker-compose.yaml`, and start the stack.

**Proxy config.** Apart from one line, the reference configs match:

```yaml
listen_addr: ":8080"
log_level: info
shutdown_timeout: 30s   # programmatic-access version only
tunnel_domain: ${TUNNEL_DOMAIN}
tls:
  cert_file: /data/tls.crt
  key_file: /data/tls.key
routes:
  echo: http://hello-mcp:9000
```

The file is written with a shell heredoc, which substitutes the exported domain for `${TUNNEL_DOMAIN}`.